**Property key spelling in Claude Code's `telemetry` mod**

In Claude Code's `telemetry` mod, a property key, or a member of a Choice (a string named with the list it is chosen from), is either a lowercase token or camelCase or PascalCase words, sent as spelled. It may use letters and `_`, at most one abbreviation of up to four letters, and one number of up to two digits after a lowercase letter, as in `costUSD`. Other text with a capital is refused, as are `pluginId` and a repeated key in any case. A Choice's key is lowercase or plain camelCase and may not respell a key the CLI reads by one spelling, such as `modelId`.